**How to show partial output with `StreamEvent` in the Python Agent SDK**

An application built on the Python Agent SDK (`claude-agent-sdk`) can watch a response form while it streams. The message type for these partial updates is `StreamEvent`, and getting it takes three steps.

1. Turn the feature on. Set `include_partial_messages=True` in `ClaudeAgentOptions`. Without that option, no `StreamEvent` ever reaches your loop.
2. Import the class with `from claude_agent_sdk.types import StreamEvent`.
3. Test each incoming message with `isinstance` and read its fields.

```python
import asyncio
from claude_agent_sdk import query, ClaudeAgentOptions
from claude_agent_sdk.types import StreamEvent


async def main():
    options = ClaudeAgentOptions(include_partial_messages=True)

    async for message in query(prompt="Create a Python web server", options=options):
        if isinstance(message, StreamEvent):
            print(message.uuid, message.session_id, message.event)


asyncio.run(main())
```

The dataclass has four fields. `uuid` identifies the individual event, and `session_id` identifies the session. The payload sits in `event`, a `dict[str, Any]` that holds the raw Claude API stream event data. The fourth field is `parent_tool_use_id`, typed `str | None`.

That last field invites a mistake. Its type allows a string, but on a `StreamEvent` the value is always `None`, since the SDK emits stream events for the main session only. A display that labels text by the subagent that produced it can't get the label from partial updates. For subagent attribution, read complete messages such as `AssistantMessage`.